**Did the proxy answer the stream request itself?**

A proxy can reply on its own to the streaming request that delivers messages to a session on a Claude Code self-hosted runner (public beta, Team and Enterprise plans). Its log will tell you, and the remedy is to allow the request to pass. The cue to look there is a status code after `SSE connect failed (HTTP` in the runner's log (v2.1.287 or later, default `--log-level info`). Apart from `no response in 30s`, any different wording inside the parentheses of `SSE connect failed (` is the error itself, which you match to that connection in the proxy's log.